Extracting several downloaded ZIP files from Claude into one shared folder risks having one part overwrite another. Giving every ZIP its own folder when unzipping prevents that. Multiple ZIP files can appear when a Claude data export is large, in which case the list of artifact links may be divided among them.